**Our SRE team wants Claude traces in their observability stack. We're on Claude Models on Google Cloud (Anthropic managed). Possible? And what else can the Admin API do there?**

Yes. The telemetry destinations API endpoints are callable on that platform, and they let you send OpenTelemetry traces to your observability platform.

You can also call the workspace endpoints (create, get, list, update, archive), the external key endpoints for customer-managed encryption keys (CMEK), the beta Usage and Cost Analytics API, and the legacy usage endpoint `/v1/organizations/usage_report/messages`. From the Rate Limits API, the endpoints offered are the ones that read limits:

* `GET /v1/organizations/rate_limits`
* `GET /v1/organizations/workspaces/{workspace_id}/rate_limits`

Use the platform's organization-level base URL and the platform's credentials for all of these calls.